The laptops in Gabriel's accounting-software shop never seem to update Claude Code, and the plugin list lacks its install counts. He suspects the new firewall.

Two hosts explain it. Claude Code uses `downloads.claude.ai` for the native installer, the native auto-updater, update version checks, and plugin executable downloads. It uses `storage.googleapis.com` for the plugin install counts and metadata shown in `/plugin`.

Version matters for the older machines: on Claude Code versions prior to 2.1.116, the native installer and native auto-updater use `storage.googleapis.com`, so those laptops need that host to update.

Gabriel allowlists both. Had he installed Claude Code through npm or managed his own binary distribution, end users wouldn't need the native installer and auto-updater uses of `downloads.claude.ai`, but its other uses, such as plugin executable downloads, apply regardless of install method.